How can spending on the model that takes over after a refusal be held down? The Claude API bills an answering attempt at that model's prices, so limiting what it writes caps the attempt. With server-side fallback, the beta feature that retries refused requests on another model, the limit can be set per fallback model: on its entry in the `fallbacks` field, set `max_tokens` or `output_config.effort`.